Two branches of a tool-rental business want the same Claude-written safety tips on their checkout receipts. The developer reuses one raw HTTP request for both, then learns that head office will supply a different API key, one that covers the entire organization. Does the request have to change?

On the Claude API, the scope of the key decides. A key scoped to the whole organization requires an extra header, `anthropic-workspace-id`, whose value is a workspace ID of the form `wrkspc_...`. The receipt request is a Messages API call, so once it runs with the head-office key it gains this line:

```bash
-H "anthropic-workspace-id: wrkspc_..."
```

The existing `Content-Type`, `x-api-key` and `anthropic-version` headers stay as they are. One exception applies: Admin API requests refuse `anthropic-workspace-id`, so the developer leaves it off those even when the key is organization-wide.